**I'm copying the bug-forwarding action from the email-agent demo (anthropics/claude-agent-sdk-demos). Do I default-export a class, or what does the file need?**

No class and no default export appear in that example. The `forward_bugs_to_engineering` action template, a TypeScript file for a one-click operation, has two named exports. `config` is typed as `ActionTemplate` and holds the metadata and parameter schema. `handler` is an async function that takes the parameters and an `ActionContext` and resolves to an `ActionResult`. All three types come from the shared `../types` module through a type-only import:

```typescript
import type { ActionTemplate, ActionContext, ActionResult } from "../types";

export const config: ActionTemplate = {
  id: "forward_bugs_to_engineering",
  // name, description, icon, parameterSchema
};

export async function handler(
  params: Record<string, any>,
  context: ActionContext
): Promise<ActionResult> {
  // action logic
}
```